# Decision guide: which observability route and signal for a Claude Agent SDK agent

**Step 1: Is the application built on the Agent SDK?** OpenTelemetry for the Claude API or for Managed Agents is covered by a different guide, titled "OpenTelemetry for the Claude API". The settings below apply to the Claude Agent SDK in Python or TypeScript.

**Step 2: Does the data need to reach a backend?** Token usage and cost can be read directly from the SDK response stream, with no export involved. OpenTelemetry export is the route when the data should land in an observability backend. Any backend that accepts the OpenTelemetry Protocol (OTLP) works, whether it is a hosted platform or a collector that you run yourself.

**Step 3: Which signal answers the question?** All three need `CLAUDE_CODE_ENABLE_TELEMETRY=1`, and each is then enabled separately.

| You want | Signal | Variables |
| - | - | - |
| Counters for tokens, cost, sessions, lines of code and tool decisions | Metrics | `OTEL_METRICS_EXPORTER` |
| A structured record of each prompt, API request, API error and tool result | Log events | `OTEL_LOGS_EXPORTER` |
| Spans for each interaction, model request, tool call and hook | Traces (beta) | `OTEL_TRACES_EXPORTER` and `CLAUDE_CODE_ENHANCED_TELEMETRY_BETA=1` |

A team that tracks how many tokens its agents spend can enable metrics alone. A team looking for where failures occurred gets API errors and tool results from log events. Neither of those two signals needs `CLAUDE_CODE_ENHANCED_TELEMETRY_BETA`.

Traces are the exception. They are a beta signal, and setting `OTEL_TRACES_EXPORTER` is only half of the requirement: the beta variable must also be set to `1`. Choose traces to see the spans recorded around each model request and tool execution. For whichever signals you pick, use `otlp` as the exporter value.